A fintech team's admin dashboard labels Claude projects by cost center. Its error handler searches message text for phrases to decide what to show the user.

Project tags errors from the Claude Admin API (beta, header `ce-project-tags-2026-10-09`) have the standard error shape, and many `400` and `403` errors name the cause in `error.details.error_code`:

```json
{
  "type": "error",
  "error": {
    "type": "invalid_request_error",
    "message": "tags: every key must name a tag key defined in claude.ai's settings",
    "details": {
      "error_code": "unknown_tag_key"
    }
  },
  "request_id": "req_018EeWyXxfu5pfWkrYcMdjWG"
}
```

The handler can branch on that code, here `unknown_tag_key`, in place of matching sentences. It must also cope with the field being absent. Most other errors, `404` errors included, carry no `details` object, so the dashboard checks that `details` exists before reading `error_code` and otherwise falls back on the HTTP status.